**How can I tell that my skill actually loads when it should? And if the policy behind it changes, do engineers really get the update without doing anything?**

For the first, Anthropic's AI-native SDLC playbook advises testing the trigger directly: ask Claude to do the relevant task in different ways and confirm that the skill loads each time. For the second, yes. When the policy changes, the skill gets changed and the policy owner signs off on that change. Engineers then pick up the new version automatically in their next session. A skill here means a folder containing a SKILL.md, whose frontmatter states when it triggers and whose body states what Claude should do.